Each need that goes beyond Claude Code's built-in tools points to a particular extension. Reaching an external service calls for MCP, and automating a workflow calls for hooks. Adding to what Claude knows is the job of skills, handing off a task is the job of subagents, and interacting with a browser is done by configuring Claude in Chrome. Extensions are layered over the core agentic loop, with the built-in tools remaining the foundation.